**Can another app or a web page open Claude on my phone straight into Claude Code?**

Yes. The Claude mobile apps for iOS and Android respond to the `claude://` URL scheme, so a third-party app, a shortcut, or a web page can send a user into the app with a link. Those links can do three things: open the Code tab, jump to an existing Claude Code session, or prefill the composer used to start a new session. For example, `claude://code` opens the Code tab.

One condition applies to all of them. The account signed in to the app needs Claude Code access. If it doesn't have access to Claude Code, the links won't work.